A prototype that turns meeting notes into action items works well against the Claude API, and now the product team wants to ship it through Microsoft Foundry, where its other services already run. The developer fears that the way the prototype talks to Claude is second-class there, or limited to a few models.

The prototype uses the Claude Messages API, Anthropic's interface for direct model prompting. Its current call, in the Python SDK with `claude-opus-5-6`, looks like this:

```python
import anthropic

message = anthropic.Anthropic().messages.create(
    model="claude-opus-5-6",
    max_tokens=1024,
    messages=[{"role": "user", "content": "List the action items in these notes: ..."}],
)
```

On Microsoft Foundry, the Messages API is available for all models. It carries the same "Available" status there as on the Claude API, and it is stable on both. The team can keep the Messages API as the foundation of the product on Foundry.